A removals company's quoting assistant gets its van-fleet and invoicing functions from remote servers, so the developer has no function definitions to edit. Everything loads at the start of each chat, and there seems to be nowhere to write "load this only on demand".

Those tools reach the Claude API from MCP servers through the MCP connector, and the tool search tool works with them. The `defer_loading` setting, which keeps a tool out of the context window until Claude discovers it through search, isn't placed on individual tool definitions in this case. It goes on the `mcp_toolset` entry. Setting `defer_loading` in that entry's `default_config` covers the whole server at once, which suits the rarely needed invoicing server. Setting it in the entry's `configs` works tool by tool, which suits the fleet server, where only some tools should be deferred. The search tool itself stays non-deferred.